End-users who want to provision and manage Claude Gateway on Google Cloud Run through `terraform apply`, instead of running the `gcloud`-based `setup.sh` script, can start from a Terraform equivalent of that script. It lives in the anthropics/claude-code repository on GitHub, under `examples/gateway/gcp/terraform/`. One caveat covers all of the Claude Gateway on Google Cloud files, this directory included: they are "provided as a working example rather than a supported production deployment", and users are told to adapt them to their own environment.